**Keeping a presigned URL out of sight**

A finished TRES Finance report is downloaded through a presigned URL that is lengthy, carries credentials and stops working after roughly 24 hours. The user should see friendly anchor text with the address hidden behind it, plus a note about the expiry. The anchor can be tailored to the report:

```markdown
[Download your ERP Pre-Sync report (CSV)](<link>)
```

The generic form is `[Click here to download your report](<link>)`. This presentation rule is set by `tres-report-create`, a skill of the TRES Finance plugin for Claude Code.